One unfamiliar string stopped a whole overnight batch at a digital comics storefront. The loader for security sign-off events from Claude Platform validates each record against fixed enums and raises an error on extra keys.

These records are Security posture events: Activity Feed activities, read through the Compliance API, that log changes to attestations of security controls. A parser for them should be forward compatible in three ways. It passes through values of `control`, `action`, or any other field that it does not know. It ignores fields that it does not expect. It treats a missing key and a `null` value alike. In Python, picking out the wanted keys with `.get()` covers all three:

```python
WANTED = ("id", "type", "created_at", "control", "action",
          "status", "previous_status", "review_date")

def normalize(activity):
    return {key: activity.get(key) for key in WANTED}
```

A missing key and a JSON `null` both become `None`.